**Q: I keep a global set of seen `eventId` values and drop repeats from MCP webhooks. An event is an event, so that's safe, right?**

No, a global set can drop deliveries that you're supposed to process. In SEP-3415, the MCP Events Extension (created 2026-10-05, Final), `eventId` in the webhook body identifies the upstream event, and one upstream event can match more than one subscription. The same `eventId` delivered on two subscriptions counts as two deliveries, and both are processed.

A receiver that deduplicates by `eventId` therefore MUST scope it to the subscription, identified by the `X-MCP-Subscription-Id` header. Key your set on the pair of that header value and `eventId`. If `evt_789` arrives under `sub_a3f1c8e2b0d49f7e` and again under a different subscription, handle it for each. To discard plain retries, use the `webhook-id` header.